**Q: How does Anthropic's dpa-review skill handle children's data? Is there an age cutoff, and what clauses does it expect?**

The cutoff is under 13. In the privacy-legal plugin of the claude-for-legal repository, the dpa-review skill's COPPA check covers data from children under 13 that is collected by an operator of an online service directed to children, or by an operator with actual knowledge. If the processing touches that data, the skill says the Data Processing Agreement needs verifiable-parental-consent flow-through, retention limits and deletion-on-request machinery. It also needs a prohibition on behavioral advertising absent verifiable parental consent, which the skill abbreviates as VPC.